**Q: When the SDK's thread helper replays my conversation, does it rewrite or strip the async tool results I sent earlier?**

It leaves them as they were. Message threads are a Messages API beta in which the server keeps a conversation for a short time, and a replay sends the full conversation again in a new thread when the old one can't be continued. During its replay, the SDK's thread helper resends an async tool's results exactly as you sent them. That holds for both kinds: a running result, sent while the call is still in progress, and a late result, which delivers the call's output on a later request. The replayed conversation therefore carries the same result content that you originally passed in.